# Troubleshooting Claude Managed Agents events

These entries cover symptoms in applications built on Claude Managed Agents (beta).

**A webhook handler never matches `session.status_idle`.** That string is the session stream's name for the event. Webhook event types are listed separately and some are named differently, so the webhook handler needs `session.status_idled`.

**A parser that splits every type into domain and action mishandles some stream items.** The `{domain}.{action}` convention covers persisted events. Stream-only event deltas do not follow it.

**The reasoning panel stays empty although `agent.thinking` arrives.** The event is a progress signal for extended thinking and never carries the thinking content. Use it to drive an activity indicator, and render the reply from the content blocks in `agent.message`. A related notice, `agent.thread_context_compacted`, means history was compacted to fit the context window.

**Sending copied agent output returns a 400 error.** Look for this block in the content:

```json
{"type": "redacted"}
```

It stands in for content withheld by Anthropic model policy and has no other fields. Only the platform emits it, and the API rejects any user event that includes one.

**A session update seems to have no effect.** Updates apply on the next turn. The `session.updated` event is emitted when the request changed at least one field, and it lists only the changed fields.

**The stream closed and nothing else arrives.** If the last event was `session.deleted`, this is expected: deletion ends any active stream, and the session emits nothing further. A processing failure is reported as `session.error`, whose typed `error` object includes `retry_status`.